**Getting a declined personal-connector task moving again**

Halfway through planning a trade show in a Slack thread, Marta asks Claude to use a service she connected on her own claude.ai account. Claude says it can't, because her organization has turned off Claude Opus 5. She wonders whether fixing this will cost her the thread or move it to another model.

In Claude Tag (Claude in Slack), tasks that use personal connectors, the connectors on your own account, need Claude Opus 5 turned on for the organization. The fix has two steps:

1. Ask your admin to turn Claude Opus 5 back on for the organization. The admin is whoever manages the organization's Claude account at claude.ai, often a different person from the Slack administrator.
2. Once it's on, ask Claude again in the thread.

Marta can stay in the same thread, which keeps running on the model it was already using.